A Claude Code subagent's requests can use a prompt cache lifetime of `5m` or `1h`, chosen in the subagent's file with v2.1.248 or later. The key is `cacheTtl`, and it belongs indented under the `experimental` map; the top level of the frontmatter is the wrong place for it.

```yaml
experimental:
  cacheTtl: 5m
```

Any value besides those two is ignored. `1h` is also ignored during periods when the Claude subscription is using usage credits. Subagent files are the only place from which Claude Code reads this field.